**Q: I inherited a wrapper that decides whether to retry a Claude call by running a regex over the error text inside one big `except`. It works, so is a rewrite justified?**

It is. Code calling the Claude API should identify errors through the SDK's typed exception classes, never by string matching on messages. The SDK defines a distinct class per HTTP status for exactly this purpose, and a single broad catch-all throws that information away.

Order the clauses from most specific to base class, separating retryable errors (429, status 500 or higher, network) from non-retryable 4xx errors. A 429 caused by a monthly spend cap is not retryable. In Python:

```python
try:
    msg = client.messages.create(...)
except anthropic.RateLimitError as e:       # retryable
    ...
except anthropic.InternalServerError as e:  # retryable
    ...
except anthropic.APIStatusError as e:       # other 4xx
    ...
except anthropic.APIConnectionError as e:   # retryable
    ...
```